Image uploads to the code execution tool in the Claude API are supported in four formats: JPEG, PNG, GIF and WebP. The code execution tool is a server-side tool, which means that Claude's code runs in a secure, sandboxed container on Anthropic's infrastructure. Images are one of its three upload categories, next to data files and text files.